# Pull request description: close two gaps in our TypeScript browser agent

**Context.** The service runs `claude-opus-5-6` with the beta browser toolset from the TypeScript SDK. `MyBrowser` extends `BetaAbstractBrowserToolset20260801`, and `backend` is our browser controller.

**Gap one: an unset policy.** We looked up a URL policy (the function that vets each `navigate` URL) by environment name:

```typescript
const browser = new MyBrowser(backend, { urlPolicy: policies[envName] });
```

A missing key yields `undefined`, which the SDK treats as if the option had never been passed. In that state the SDK checks no URL, and the API does no filtering of the URLs Claude opens. An explicit `null` has the opposite effect: each `navigate` to a URL is refused. Python's `url_policy=None` works like `null`. This change drops the lookup and always passes a real function.

**Gap two: schemes.** The SDK doesn't inspect a URL's scheme, so refusing `javascript:`, `view-source:`, `data:`, `file:`, and any other unintended scheme is the driver's job. Like most drivers, ours needs just `http` and `https`.

```typescript
import { type BetaURLContext, ToolError } from "@anthropic-ai/sdk/helpers/beta/toolsets";

const SCHEME_PREFIX = /^[a-z][a-z0-9+.-]*:/i;

function isAllowed(url: string): boolean {
  const withScheme = SCHEME_PREFIX.test(url) ? url : `https://${url}`;
  const parsed = URL.parse(withScheme.replaceAll("\\", "/"));
  const web = parsed?.protocol === "http:" || parsed?.protocol === "https:";
  return web && parsed?.hostname === "example.com";
}

function urlPolicy(ctx: BetaURLContext, url: string): void {
  if (!isAllowed(url)) {
    throw new ToolError(`blocked: ${url} is not on an allowed host`);
  }
}

const browser = new MyBrowser(backend, { urlPolicy });
```

**Behavior after merge.** When `urlPolicy` returns normally, the URL is allowed. When it throws `ToolError`, our `navigate` doesn't run and Claude reads the error text. This check is still example-level code and isn't production grade.